Putting an artifact, page, app or project online without a Git repository or a command line is possible through a short request to Claude, according to one Claude marketplace listing. Claude publishes the work and hands back a link to it. The request is "Deploy this to Nimbus Land", and the plugin that carries it out is Nimbus Land.